Is it an on/off switch, a string, or something else? A developer at an escape-room company is filling in a shared settings object for the hint bot, which resends the same long room script to `claude-opus-5-6` whenever a team gets stuck. He wants that script billed more cheaply on repeats and needs the exact setting.

On the Claude API this is automatic prompt caching, which caches the request's last cacheable block. The request field is named `cache_control`. Its value is an object, and that object's `type` is the string `"ephemeral"`. With the TypeScript SDK:

```typescript
const response = await client.messages.create({
  model: "claude-opus-5-6",
  max_tokens: 16000,
  cache_control: { type: "ephemeral" },
  system: roomScriptText,
  messages: [{ role: "user", content: "We found the brass key. What now?" }],
});
```

He should expect full cost on the first request, then a lower cost for the cached portion on later ones.